An owner whose order totals USD 888 against a USD 1,000 vendor minimum, with a vendor that will not ship below it, faces a real decision. Three numbers frame it: the extra units (one more case, 40 filters), the extra dollars (USD 148), and the extra days of stock (about 10 at 4.1 per day). Reporting all three each time, letting the owner choose, and never quietly padding the order up to the minimum are instructions to Claude in the inventory-planner skill of Anthropic's small-business plugin.